**Q: There's a nightly janitor job in our sandbox project that strips IAM grants and custom roles it doesn't recognize. It never touches buckets, though. Okay to host the EFS bucket there? And what do I install?**

That project doesn't qualify while the job runs. Customer-owned storage for Enterprise Frontier Safeguards (EFS, in beta) on Google Cloud Storage needs a Google Cloud project where no automation removes custom roles, grants, or buckets. Your job spares buckets, but it removes the other two. Choose a different project, or stop that cleanup in this one.

Two tools are required:

- Terraform 1.9 or later
- the Google Cloud CLI

If your Terraform is older than 1.9, upgrade it before you start.